**Worked example: managed Claude Code settings for telemetry and updates**

A platform team manages Claude Code for its organization and has two goals. Its OpenTelemetry backend rotates tokens, so export headers need regenerating, and it wants one release channel for everyone.

*Telemetry.* The team writes a script that prints a JSON object of string header values on stdout and points `otelHeadersHelper` at it. The setting accepts an executable path or a shell command line and is unset by default. Claude Code calls the script when it starts and again periodically, using the result as headers for exports over `http/protobuf` or `http/json`. To set how often the headers refresh, the team uses `CLAUDE_CODE_OTEL_HEADERS_HELPER_DEBOUNCE_MS`.

*Updates.* The key `autoUpdatesChannel` selects the channel for background auto-updates and for `claude update`. Left unset, Claude Code follows `"latest"`, the most recent release. The team prefers `"stable"`, a version that is typically about one week old and skips releases with major regressions.

Both keys are valid in any settings file. The team puts them in `managed-settings.json`, because setting `autoUpdatesChannel` in managed settings enforces one channel across the organization:

```json
{
  "otelHeadersHelper": "/bin/generate_otel_headers.sh",
  "autoUpdatesChannel": "stable"
}
```

*One exception.* Some developers installed Claude Code with Homebrew, and Homebrew installs ignore `autoUpdatesChannel`. Their channel depends on the cask: `claude-code` tracks stable and `claude-code@latest` tracks latest. The team asks those developers to use the `claude-code` cask, and notes that `claude update` defers to `brew upgrade` on their machines.